Connecting an AWS account or Google Cloud project to a platform's end customer user profiles starts with an admin or owner of the organization that creates those profiles. If the organization is on Claude Platform on AWS, that person signs in from AWS with the **Admin** role, opens the Claude Console's Grants or Programs page and clicks **Open Verification Portal**. Otherwise they visit `portal.anthropic.com`. Linking begins under **Linked accounts** in the Verification Portal, except for AWS accounts wanting zero data retention or Enterprise Frontier Safeguards, whose links start from AWS.